**Q: I'm new to the Zoom Meeting SDK on Windows and honestly can't tell which of my listener methods are getting called. What's a simple way to find out?**

Add basic `std::cout` logging to the callbacks. The Zoom plugin's Windows Meeting SDK guide recommends this pattern for debugging because it shows when each callback fires. In its examples, `onZoomIdentityExpired()` prints that the JWT token needs to be regenerated, and `onMeetingStatisticsWarningNotification(StatisticsWarningType type)` prints the warning type as a number with `static_cast<int>(type)`.

```cpp
void AuthServiceEventListener::onZoomIdentityExpired() {
    std::cout << "[AUTH] Zoom identity expired! Need to regenerate JWT token." << std::endl;
}

void MeetingServiceEventListener::onMeetingStatisticsWarningNotification(StatisticsWarningType type) {
    std::cout << "[MEETING] Statistics warning: " << static_cast<int>(type) << std::endl;
}
```